"Planning the Reusable Skill Contents" is Step 2 of the skill-creator guide in Anthropic's plugin-dev plugin. It analyzes each concrete usage example in two passes. The first considers how to execute the example from scratch. The second identifies which scripts (executable code), references (documentation loaded into context as needed) and assets (files used in output) would help when the workflow runs repeatedly. The step produces a list of the reusable resources to include in the Claude skill.